**Two checks on a replayed thinking block**

Every `thinking` block that the Claude API returns has a `signature`, which records the producing model, the conversation before the block and the previous thinking block. Preserved thinking verifies this record when the block is sent back. The *model check* comes first and asks whether the model now reading the block reads blocks from the model that wrote it. The *prefix check* follows and asks whether the conversation before the block is unchanged.

A block that fails the model check is reported as `model_binding_mismatch`. The conversation has reached a model that cannot read its earlier thinking, typically through a downgrade, a route to a cheaper model or a fallback. The result has no `pattern` and no header. Nothing in the history was altered, so the correct description is reasoning lost by routing. The request's `model` field is outside the conversation record, and changing it never fails the prefix check.

The code that performs a switch often changes other things too, and those changes are edits. When a re-rendered prompt or tool list stays in place after the switch, the break appears as `system_rerendered`, `tool_set_changed` or `tool_schema_changed`. A banner added to `system` during a fallback is one example, and a prompt chosen by whichever model answered last is another.

Removing thinking at the switch is also an edit, and it can surface as `predecessor_missing`, the chain-check result for a thinking block taken out of the middle of the history. A client should never filter thinking when the model changes. The API handles unreadable blocks itself: as of 2026-09-03, it dropped a block that the current model could not read and did not reject the request.